**What the Safety Cases API lets your tools do**

The Safety Cases API supports three actions from your own tools: listing Safety Cases, reading their flagged messages, and sending your team's response. It is part of Enterprise Frontier Safeguards, the Claude Messages API feature that gives eligible organizations Zero Data Retention on Claude's most capable models. A related part, Enterprise Frontier Safeguards for customer traffic, allows an approved company to offer the safeguards to its own eligible customers.